Suppose a maintainer, Ravi, sets out to refresh a bundled third-party library in the Anthropic SDK for Python with newer code from the original project. He needs to do it without losing the local changes.

The library is httpx-aiohttp, vendored (copied in) at `src/anthropic/_vendor/httpx_aiohttp/`. Its `NOTICE.md` gives the procedure:

1. Re-copy the code from upstream, the original httpx-aiohttp project.
2. Re-apply any listed modification that upstream still lacks.
3. Record any other edit under Modifications.

The modifications listed for version 0.2.0 are a provenance header that Anthropic PBC added to each file in 2026 and two changed entries of `AIOHTTP_EXC_MAP` in `transport.py`: `aiohttp.ClientConnectionError` maps to `httpx.ConnectError`, and `aiohttp.ConnectionTimeoutError` maps to `httpx.ConnectTimeout`. Ravi checks each against the fresh copy and re-applies those still missing.